The Klaviyo plugin in the Claude marketplace lists 24 tools. By their names, they cover ten areas: account details, campaigns, catalog items, events, metrics, flows, lists, segments, images and profiles. The tool list opens with `get_account_details` and closes with `get_campaign_report`. Profiles have the most tools, with six, and campaigns come next with five.